A physics tutoring app built on the Claude API sometimes gives a final answer that a teacher marks as wrong. Its developer sees only the result and cannot tell whether a number was misread or a bad premise crept in, so he keeps rewording the prompt blindly.

Chain-of-thought verification addresses this. It is one of Anthropic's advanced techniques against hallucination, which means output that is factually incorrect or inconsistent with the context. The developer uses thinking, Claude's reasoning feature, with the setting `display: "summarized"`. When an answer looks wrong, he reads the summarized reasoning in the `thinking` blocks.

That review can reveal faulty logic or assumptions. If the summary for a sliding-block problem treats the surface as frictionless although the question gave a friction value, he has found the point where the answer went astray and knows what to work on.